Living far from any big tech hub, a founder building farm-equipment maintenance software on Claude travels only a few times a year. He wants to know which gatherings for founders exist, who runs them, and what he can follow from home.

Claude Startups, Anthropic's program for early-stage founders, sorts its events into three kinds. "From Anthropic" covers Founder House, Founder Days, Builder Days, and hackathons, all hosted by Anthropic's team. "From the community" covers meetups and demo nights organized by founders building with Claude. "From anywhere" covers online content: livestreams, AMAs (ask-me-anything sessions), and on-demand sessions. The third kind suits his months at home, since on-demand sessions can be watched on his own time. The first two kinds are the ones to consider when he plans his trips.